# Questions and answers: push delivery instead of polling the Zoom API

These answers follow the rate-limiting guide in the rest-api skill of the partner-built Zoom plugin, part of Anthropic's knowledge-work-plugins repository.

**How should an app learn that a meeting's status changed?**
It should receive webhook events. The guide marks polling, meaning repeated requests on a timer, as the approach to avoid and shows both patterns:

```javascript
// DON'T: Poll for meeting status changes
setInterval(async () => {
  const meetings = await zoom.request('GET', `/users/${userId}/meetings`);
}, 60000);

// DO: Receive webhook events
app.post('/webhook', (req, res) => {
  handleEvent(req.body);
  res.status(200).send();
});
```

The first block spends an API call every 60 seconds whether or not anything happened. The second passes the incoming event to `handleEvent` and replies with HTTP 200.

**Where is the webhook implementation covered?**
The guide points readers to zoom-webhooks.

**What about Quality of Service data?**
The same preference for push applies. The guide recommends QSS, which is push-based, over polling the Reports API. It states that QSS streams telemetry via webhooks/WebSocket, sends data 4-6 times per minute and "Drastically reduces API call volume".

**Are these the only recommended ways to lower rate-limit pressure?**
Webhooks and QSS are two of five best practices. The remaining three are to cache GET responses, to use list endpoints with pagination, and to distribute bulk creates across users.